The Claude Platform on AWS guide, published at `https://platform.claude.com/docs/en/build-with-claude/claude-platform-on-aws.md`, shows how to use the `AnthropicAWS` client in each SDK language. It also covers five configuration topics: SigV4 authentication, credential precedence (which credential wins when several are available), short-term API keys, the `workspace_id` value, and region requirements. A developer setting up `AnthropicAWS` for the first time can find the language example and these rules on the same page.